Aiko is writing a thin in-house HTTP wrapper for fetching her organization's user profiles from the Claude API. Before coding the parser she needs to know what comes back at the top level and which headers the call takes. Her first draft assumed a bare array.

The List User Profiles endpoint, `GET /v1/user_profiles`, returns an object with two fields. `data` is an array of `UserProfile` objects, the user profiles on the current page. `next_page` is either a string, the cursor for the next page, or `null` when there are no more results. Aiko's wrapper therefore reads profiles from `data` and declares `next_page` as a nullable string.

The endpoint accepts two optional headers, both strings: `anthropic-version` and `anthropic-workspace-id`. A typical request sends `anthropic-version: 2026-10-21`.